**A client sent my MCP server `"elicitation": {}`. Which modes does that cover, all of them or none?**

It covers form mode only. In Model Context Protocol (MCP) version 2026-07-28, the `elicitation` field of `ClientCapabilities` is present if the client supports elicitation from the server. It has two optional sub-fields, `form` and `url`, one for each mode. An empty object implicitly declares form mode:

```json
{
  "elicitation": {}
}
```

A client that supports both form mode and URL mode names the two explicitly:

```json
{
  "elicitation": {
    "form": {},
    "url": {}
  }
}
```

So the client you're talking to has declared form mode and has not declared URL mode.